**Can I add Claude Academy access to the admin key we already have?**

*We have an existing admin key for our Claude Enterprise org. I figured I'd just edit it to allow reading Academy course records, and reuse it for our second org too.*

Neither part of that plan works. Listing Claude Academy enrollments through the Admin API requires an Enterprise Admin API key with the `read:academy` scope, and that scope can't be added to an existing key. Ask your organization's primary owner to create a new key with the scope in claude.ai.

The key also reads only the organization that it was created in. For your second organization, its primary owner has to create a separate key there. The endpoint is unavailable to organizations with HIPAA readiness enabled.